**`*.example.com` in `allowed_hosts` with `example.com` in `allowed_domains`**

The wildcard entry `*.example.com` in the `allowed_hosts` list of a `limited` Claude Managed Agents (beta) environment matches subdomains and not `example.com` itself. If it is the only entry and a web tool lists `example.com` in `allowed_domains`, the session is still created, because the check at session creation counts `example.com` as within `*.example.com`. The tool, however, returns nothing from `example.com` itself.